**Will a long job die when the bookstore disconnects?**

An independent bookstore is leaving a service that writes shelf-talker blurbs with Claude, and several long generations are mid-flight. The developer asks whether those will fail and who pays for them.

Under Linked billing in Claude Platform OAuth, which is in beta, unlinking affects new work and running work differently. Requests already in progress complete, and the bookstore is billed for them. New requests that bill the bookstore typically stop within about 10 seconds, whether the unlink came from the developer's side or from the bookstore's own organization.

The stop doesn't lift by itself. Billing to the bookstore resumes only after it approves the app again and the back end exchanges the code from that new approval. If the bookstore might return next week, the developer should plan for that approval and exchange.